**Q: Filling in a feature matrix for Claude Platform. What goes under "status" and "ZDR" for data residency?**

Under status, write stable. Data residency, which consists of inference geo (where model inference runs) and workspace geo (where data is stored at rest and endpoint processing occurs), is stable on the Claude API, Claude Platform on AWS and Claude Models on Google Cloud (Anthropic managed).

Under ZDR, meaning zero data retention, write eligible, with the footnote that restrictions apply to Covered Models.

Two platform footnotes belong in the matrix as well. On Claude Platform on AWS, workspace geo is not configurable and Managed Agents sessions run with workspace geo `"us"`. On Claude Models on Google Cloud (Anthropic managed), neither workspace geo nor the workspace's inference geo settings are configurable.